**Q: After a compaction, a tool I'd added mid-run with `add_tools()` seemed to vanish for the model. Is that possible?**

It's rare but possible. In the Anthropic Python SDK tool runner, combining the `compact-2026-09-04` and `inline-tools-2026-09-15` betas, a compaction response (the summary that replaces earlier messages) can come back without `tool_changes` even though the summarized messages added or removed tools. When that happens, the model reverts to the tools listed in the `tools` param, and the runner doesn't notice.

The fix is on your side: after that compaction, call `runner.add_tools()` or `runner.remove_tools()` again for each change you want restored. This applies to removals as well, since a tool you removed from the original `tools` list would be back in the model's view.